**`credentialKind` and `credentialHelper`**

`credentialKind` determines how Claude Desktop on 3P authenticates for a plugin marketplace entry. Its values include `"userGit"`, `"inferenceCredential"`, and `"credentialHelper"`. The related field `credentialHelper` holds the path of the organization's helper. It's required when `credentialKind` is `"credentialHelper"` and isn't valid with any other kind. This entry uses `"userGit"` and so carries no helper path:

```json
{
  "source": "github",
  "repo": "acme-corp/claude-plugins",
  "credentialKind": "userGit"
}
```